**Q: If I grab Anthropic's Migration starter kit, I'm getting the exact setup that ported Bun to Rust, yes?**

No. Anthropic offers the Migration starter kit alongside its July 16, 2026 guide, "How Anthropic runs large-scale code migrations with Claude Code," and notes explicitly that the kit is not what the guide's specific ports ran on. That applies both to Jarred Sumner's migration of Bun from Zig to Rust and to Mike Krieger's Python-to-TypeScript port. The kit is a generalized template of the migration process in the guide, a six-step process that Anthropic generalized to be relevant to multiple languages and scenarios.